# Five misconceptions about client-side fallback

Client-side fallback is beta middleware in the Claude SDKs, meaning code that runs around each request. It resends a refused request to the next model on a list that the developer supplies.

**"It is the default way to retry a refusal."** Server-side fallback comes first wherever it is available, since it takes one request rather than two. Client-side fallback is one of two other routes. The remaining one is a retry written by hand with fallback credit, meant for applications that call the API over HTTP or need custom logic.

**"It covers Managed Agents too."** The feature exists only on the Messages API. A refused turn in Managed Agents must be handled by other means. During the beta, the calls that the middleware handles are those to the SDK's beta Messages methods.

**"Running out of models throws an exception."** When all listed models decline, the caller receives the last refusal as the response, with no error raised.

**"Streaming needs special code."** An application streams as usual. The middleware adds the fallback model's events to the stream that is already open. One duty remains: certain refusals aren't retried in a stream, so the stop reason still has to be checked.

**"It is a Python feature for the Claude API alone."** The middleware ships in the Python, TypeScript, C#, Go, Java, PHP and Ruby SDKs. Its beta also extends beyond the Claude API to Amazon Bedrock (bedrock-runtime included), Claude Platform on AWS, Microsoft Foundry, and Claude Models on Google Cloud in both the Anthropic managed and Google managed forms.